**Enterprise Data Controls showed up on our Claude Platform onboarding checklist. What can I actually change with it?**

It gives you two options, both for Anthropic-managed storage. The first concerns encryption: you can use a customer-managed key, which is a key you hold in your own key management service. The second concerns review: you can turn off Anthropic Human Review.

A workspace that uses these options is still not on Enterprise Frontier Safeguards (EFS), the beta Zero Data Retention offering. EFS requires your own bucket, whereas on Anthropic-managed storage Anthropic stores encrypted copies of the workspace's prompts and responses. Under EFS, Anthropic Human Review is always off, so Enterprise Data Controls is how that setting becomes available to workspaces that remain on Anthropic-managed storage.